**Design note: a Plugin detail view built on Get Plugin**

This note lays out an internal page that shows one Plugin. Its data comes from Get Plugin (`GET /v1/organizations/plugins/{plugin_id}`) in the Claude API's Plugins API, so it applies only to Claude Enterprise organizations without HIPAA readiness enabled. Values quoted here come from a sample 200 response, an object with `"type": "plugin"`, and other Plugins may carry different ones.

**Header.** Show `display_name` as the title and `description` beneath it. Place `id`, `name` (`code-review-helper` in the sample) and `manifest_version` (`1.2.0`) on a secondary line.

**Origin panel.** Group `marketplace_id` (`marketplace_01HxQ3v9KpZ2mTn8RwLc4Ys7`), `owner`, `created_at` and `updated_at`. `owner` is an object, `{"type": "organization"}` in the sample. `created_by` is an object too, holding `email_address`, `user_id` and a `type` such as `user_actor`.

**Components table.** Because `components` is an array, render one row per entry with columns for `name`, `type` and `description`. The sample yields a single row for `review-pr`, whose type is `skill`.

**Content scan panel.** Display the three members of `content_scan` together. The sample pairs a `status` of `completed` with an `assessment` of `warn` and a `reason` of `credential_exposure`, so a panel that printed only `status` would hide the warning.

**Installation panel.** Present `organization_installation_preference` (`auto_install`) next to `organization_installation_preference_inherited`, a boolean that is `true` in the sample. The `reach` field, with the sample value `contained`, goes in this panel as well.